Zencoder is a company that provides AI agents for software engineering. It was founded by Andrew Filev and, according to Anthropic's customer case study, has a global team of 60+ engineers. That team is building a platform of enterprise-grade AI coding agents that integrate directly into developer workflows. The professional developers who use Zencoder work at organizations ranging from small startups to Fortune 500 enterprises.